**Q: What's the number in the footer of the morning-plant-pulse dashboard?**

It is the count of production days stored. The footer of the Operations Command Center, the dashboard generated by the morning-plant-pulse skill in Anthropic's Claude for Manufacturing plugin, reads:

```
Generated by morning-plant-pulse — Manufacturing · <N> production days stored
```

The `<N>` value is printed from the `query`. Like every other number on this static page, the stored-day count is also included in the figures block, which covers all the numbers the dashboard shows.